Getting an Anthropic API key in the Claude Console takes four steps. First, sign in to the Claude Console, or create an account if you have none. Second, check your credit on the Billing page. Third, create a key on the API keys page. Fourth, copy the key, since the Console displays it in full only once.